The address that a ski resort's developer copied for the lift-status MCP server reads `https://lifts.example.corp/mcp`, and the plan is to paste it unchanged into the settings that connect the server to Claude Enterprise. Two things about it don't fit an MCP tunnel route, which is the entry in `config/mcp-proxy.yaml` that maps a name to a server's internal URL.

An internal URL has the form `scheme://host:port` and carries no path. The developer drops `/mcp` and adds the port that the server listens on:

```yaml
routes:
  lifts: https://lifts.example.corp:8443
```

The scheme matters as well. Because this URL starts with `https://`, the proxy settings also need either `include_system_cas` or a mounted `ca_file`. That extra requirement applies to `https://` routes; the reference Docker Compose config shows plain entries such as `http://docs-mcp.example.corp:8080`.